A contractor who previously worked with Claude Platform joins a warehouse-inventory assistant project that runs on Claude Platform on AWS. His attempt to open a flagged message is refused with a 403, and he reaches for the checklist that he used at his last job.

The fix for a 403 on a Safety Cases API message read, meaning a request to read a flagged message, depends on the platform. On Claude Platform on AWS, and likewise on Claude Models on Google Cloud (Anthropic managed), you check your setup against each step of the Safety Cases API's access setup, titled "Get access". His old checklist, about an access token with the `flagged_messages:read` scope and the admin role, is the guidance for Claude Platform. For this project he goes through the access steps in turn, fixes any that aren't met, and retries.